**Q: Quick PR sanity check. A teammate added a cast and a type-ignore comment so our outdated Claude SDK would accept `workflow_run.*` events. It runs. Approve?**

I'd request changes. An SDK release that predates dynamic workflows in Claude Managed Agents (beta) has no types for the `multiagent_20261001` block or the `workflow_run.*` events, and neither casting them nor silencing the type checker is the way to bridge that gap.

Ask for an SDK upgrade first. The release that adds dynamic workflows types both the block and the events; for Python it is 1.13.0 or later. If the team declines to upgrade, or no release for your language has the types yet, build the request with cURL or the `ant` tool and leave a note to upgrade later.